**My validator raises an error whenever a `sha256:<hash>:<path>` argument in a Claude remote transcript has no companion text. Is that rule too strict?**

Yes, make it a note instead of a failure. In Compliance API remote session transcripts (Claude Enterprise), that value in a `tool_use` block's `input` replaces a long text argument sent to a connector through a file, which happens in some organizations. The `tool_result` normally ends with one entry per reference, headed `[Text from file sha256:<hash>:<path>]`.

Legitimate gaps exist. The entry can be missing when, for example, the call was denied, the user stopped Claude while it was running, the text was edited before it was sent, or the session ran on a self-hosted runner pool. File uploads and attachments use the same kind of reference and get no entry.